`applyHostContext(ctx)` is the handler that Anthropic's `build-mcp-app` skill defines so that an MCP-app widget follows the host's theme. It toggles a `dark` class on the document element when `ctx.theme === "dark"` and calls `applyHostStyleVariables(ctx.styles.variables)` when those variables are present. The handler is assigned to `app.onhostcontextchanged` before `await app.connect()`, then called once with `app.getHostContext()`.

```js
function applyHostContext(ctx) {
  document.documentElement.classList.toggle("dark", ctx?.theme === "dark");
  if (ctx?.styles?.variables) applyHostStyleVariables(ctx.styles.variables);
}
app.onhostcontextchanged = applyHostContext;
await app.connect();
applyHostContext(app.getHostContext());
```